Gaps found in a regulatory review close over time, so a legal team needs a way to follow them. One skill in Anthropic's claude-for-legal repository has Claude store its results in a markdown file that carries a date, and the remediation plan table in that file then serves as a tracker whose status is updated as each item closes. This is the output format of reg-gap-analysis, a skill in the ai-governance-legal plugin.